The developer of a ski resort's operations agent is about to paste Anthropic's "Communicating clearly" text into a Claude Fable 5.2 system prompt, hoping for more readable end-of-day handoffs. That text asks the model to write for an intelligent but low-context reader. The prompt, however, already holds a dozen writing rules added for an older model.

Those rules should be pruned first. Claude Fable 5.2 follows style rules closely, so a hard limit like this one can make its prose choppy:

```text
one instruction per sentence, in 20 words or fewer
```

The order of work is to read the existing style rules, remove the ones that are no longer needed, and only then add the "Communicating clearly" block. The edited prompt belongs in new conversations only, because resuming a stored conversation after changing `system` can fail Claude Fable 5.2's prefix check with a 400 error.